`deploymentDisplayName` and `deploymentDisplaySubtitle` are Claude Desktop keys that name the connection in the app's window. In a device profile for Claude for Government, both should be left unset. The app discards them once it downloads the user's configuration after sign-in, so a name or subtitle that an administrator writes into the profile does not last beyond that download.